**Q: Suppose a task fails in the baseline and Claude suspects the test is wrong rather than my app. Can it just fix the test?**

It depends on what is wrong. The baseline step of Anthropic's single-agent-loop-kit skill has Claude read every failing task and decide whether the app failed or the eval is wrong. Eval bugs get fixed right away, since changing the eval later makes earlier numbers useless. A bug in a check is Claude's to fix. An expected outcome is not: if Claude thinks one is wrong, it lists it at the check-in after the baseline, along with what the system did instead, and the person decides. Without that rule, the skill says, the eval drifts toward whatever the system does today, bugs included.